**Q: I just joined the company and everyone talks about asking Claude things in Slack. How can I tell whether it's even set up in my workspace?**

Open any channel and start typing `@Claude`. If the Claude app that powers Claude Tag is installed, Slack autocompletes to a Claude entry carrying an app badge. Should more than one Claude app show up, check with your Claude admin, the person who manages your organization's Claude account at claude.ai, about which one to use.

If nothing autocompletes, or the only match is a person named Claude, the app isn't installed in that workspace, and your Claude admin needs to set it up.